An intruder who holds a connect token and a certificate's private key from your tunnel stack can run a proxy that Anthropic trusts and read your requests. If the private key of your certificate authority (CA) might have been exposed, keep that CA off the Claude Enterprise MCP tunnel for good, even while installs that depend on it are failing. The action that an Owner must not take here is adding the CA again.